**`input_json`, the buffer in Claude's tool input accumulation contract**

`input_json` is the string buffer in the three-step contract for assembling streamed tool input from the Claude Messages API. The steps are the same with or without `eager_input_streaming`.

1. A `content_block_start` event with `type: "tool_use"` creates the buffer: `input_json = ""`.
2. Every `content_block_delta` with `type: "input_json_delta"` extends it: `input_json += event.delta.partial_json`.
3. The `content_block_stop` event signals that the buffer should be parsed.

The third step needs error handling, since the buffer can contain invalid JSON, notably under fine-grained tool streaming, where the server does not validate fragments.